A recipe app shows Claude's reply as it arrives. When a user pastes a link to a cooking blog, the output stops for a moment and then resumes. The developer suspects a dropped connection and considers restarting the request whenever events stop.

That gap is expected behavior of the web fetch tool, the Claude API tool that retrieves full content from webpages and PDF documents. With streaming enabled on a Messages API request, fetch events are part of the same stream, and the stream pauses while the content is being retrieved.

The app can recognize the pause from the events around it. First comes a `server_tool_use` block named `web_fetch`, and the URL is streamed into it. Next is the pause while the fetch runs. Then a `web_fetch_tool_result` block arrives and Claude's response continues. The app can show a "reading the page" indicator between those two blocks.